Say a call to Claude Platform on AWS needs investigation. If you plan to trace it with AWS tooling or raise it with AWS support, supply the primary ID, which CloudTrail indexes and which is returned in the `x-amzn-requestid` response header. If Anthropic support is the contact, supply the secondary ID from the `request-id` header. Every response includes both headers.